**I'm new to administering Claude Desktop on 3P. How do I control which models people can pick and which one is the default?**

Set the managed-configuration key `inferenceModels`, an object array available since version 1.2581.0. The models you list there are the ones the picker shows, and they take the place of any that the app discovers from the provider. Order matters, because the first entry is the default. An entry can be a plain model ID string, or an object whose `name` is required:

```json
[
  {"name": "claude-sonnet-5",
   "supports1m": true},
  "claude-opus-4-8"
]
```

Here `claude-sonnet-5` is the default and gains a 1M-context variant, which is right only if your deployment accepts 1M-token context for it. Use your provider's exact model IDs.